Adaptive thinking is the only thinking setting that Claude Opus 5.6, Claude Sonnet 5.6 and Claude Opus 5.5 accept on the Claude API. Setting thinking to `disabled` returns a 400 error on these three models, and so does passing `budget_tokens`. A valid TypeScript SDK request for Claude Opus 5.6 looks like this:

```typescript
const stream = client.messages.stream({
  model: "claude-opus-5-6",
  max_tokens: 64000,
  thinking: { type: "adaptive" },
  messages: [{ role: "user", content: "Analyze this problem" }],
});
```